**Can someone give me the short checklist for the Defense Access tier in Anthropic's Cyber Defender Program? I'd love to hand my team one list and be done.**

The Anthropic Cyber Defender Program Requirements (version 1.0, effective November 16, 2026) summarize the Defense Access tier with these items:

- Defense Access only
- Separate workspace or cloud account
- Data retention on (if exempt, a pen test before general availability)
- Short-lived credentials
- Vulnerability management
- Misuse logging and monitoring
- A fallback if model access is suspended

Don't treat the list as complete, because it is a summary and the full requirements still apply. For a Constrained Offering, for instance, misuse logging means attributing each Program Model invocation to the Approved End Customer and individual user and retaining logs for at least 90 days.